**Q: I'd like each log line from my launcher to say which job and which session it belongs to. Do I generate those identifiers?**

You don't need to. In self-hosted Claude Managed Agents (beta), the poller `ant beta:worker poll` sets two variables for the `--on-work` script, which is the script it calls for every work item that it claims from the environment's queue:

- `ANTHROPIC_WORK_ID` names the claimed work item itself.
- `ANTHROPIC_SESSION_ID` names the session that the work item represents.

Read them directly in the script:

```bash
echo "work=$ANTHROPIC_WORK_ID session=$ANTHROPIC_SESSION_ID starting sandbox"
```

The similarly named `ANTHROPIC_WORK_SECRET` is not part of this pair. The poller doesn't set it.